**Q: I've been calling the Claude API for a while, but not the Claude Tag endpoints. When I read a Bundle's network rule, what version and beta headers does the call take, and are they mandatory?**

Get Bundle Domain, the beta organization endpoint that returns one Bundle Domain (a Bundle's network rule), accepts two headers that are both marked optional. `anthropic-version` is a string, and `anthropic-beta` is an array of AnthropicBeta values. Anthropic's example request for this endpoint sends both, with these values:

```
anthropic-version: 2026-10-21
anthropic-beta: experimental-claude-tag-2026-10-21
```

They go on a request to `GET /v1/organizations/claude_tag/bundles/{bundle_id}/domains/{domain_id}`.